**I have admin rights on my Cloud KMS key, yet Google Cloud blocks me from granting Anthropic's service account access to it. What could cause that?**

Check whether your Google Cloud organization enforces domain restricted sharing, the constraint `constraints/iam.allowedPolicyMemberDomains`. When enforced, it blocks the grant to Anthropic's service account that Claude's customer-managed encryption keys (CMEK) setup requires.

You have two ways to fix it:

1. Add a project-level exception to the constraint.
2. Allow Anthropic's Cloud Identity customer ID. Contact Anthropic to get the ID.

Once one of these is in place, make the grant on the key to `anthropic-cmek-client-us@gcp-anthropic-cmek-clients.iam.gserviceaccount.com`.